**We're putting together a dashboard of Zoom Phone call queues with their analytics and recordings. How many different read scopes does that involve?**

Two scope names, going by the granular scopes reference in the Zoom plugin, a partner-built plugin in anthropics/knowledge-work-plugins. List call queues and List call queue analytics share one OAuth scope: `phone:read:list_call_queues:admin` or `phone:read:list_call_queues:master`. No analytics-specific scope is listed for the analytics endpoint.

Recordings are separate. Get call queue recordings uses `phone:read:list_call_queue_recordings:admin` or `phone:read:list_call_queue_recordings:master`, and the queue-listing scope is not listed for that endpoint.